To get persistent agent memory working on Amazon Bedrock, a developer needs two things: setup instructions and the correct beta header. The feature in question is memory stores, part of Claude Managed Agents and currently in beta. For the setup, follow the documentation that AWS provides. For the header, Bedrock memory store requests use `managed-agents-2026-04-01`, not `agent-memory-2026-07-22`.